Some Retrieval-Augmented Generation designs need the knowledge base searched on every question, so that Claude always has search results to cite. In the Claude Messages API, the request names the custom search tool as the one that must be called. The argument for this in the Python SDK's `client.messages.create`, used here with `model="claude-opus-5"` and a tool named `search_knowledge_base`, is `tool_choice`:

```python
tool_choice={
    "type": "tool",
    "name": "search_knowledge_base",
    "disable_parallel_tool_use": True,
}
```